Good Claude Code setups in large codebases can stay tribal, Anthropic observed in May 2026, leaving newcomers without what experienced users have assembled. The fix it describes lets an engineer on their first day install a single package and gain the context and capabilities existing users already have, with later updates pushed organization-wide through managed marketplaces. That package, which bundles skills, hooks and MCP configurations together, is a plugin.